**When the edit fails, deleting and recreating fails too**

A ferry operator's developer tried to edit one of the rules that decide which web hosts Claude can reach from Slack, and the call was rejected. Her fallback was to remove the rule and add a fresh copy, but the removal was rejected as well.

These rules are domain entries in a Claude Tag Bundle, managed through the Claude Tag API, which is in beta and available only to Claude Enterprise organizations. Her entry has `read_only` set to `true`. The API can read such an entry, for example with `GET /domains/{domain_id}`, but it can't change it. An update (`POST /domains/{domain_id}`) and a delete (`DELETE /domains/{domain_id}`) each return `400` with `domain_read_only`. Her code should check `read_only` before either call and skip the entry when the value is `true`.